A university's admissions team tries to store a secret so that Claude can call its applicant-tracking service. The request fails with `400`, citing a network rule, though the team has never set one up.

On a credential request to the Claude Tag API (beta, Claude Enterprise organizations only), this is `credential_host_restricted`. What the message calls a network rule is a domain entry, an item in a Bundle that allows or blocks requests to hosts. Such an entry blocks, or holds for approval, requests to one of the credential's hosts or to its token endpoint.

The entry needn't be in the admissions team's Bundle. It can live in any Bundle, even one attached somewhere else, so another department's entry may be responsible. It also counts when it blocks only some methods or paths. If the credential doesn't need the host, dropping it is the fix; otherwise the entry must be found and changed.